`HasNext()` and `Next()` are called differently in the manual pagination loop of the Anthropic C# SDK. `HasNext()` is a plain call with no `await`, and it tells the loop whether to stop. `Next()` is awaited, because it requests the following page from the Claude API. On each pass, the `Items` property supplies the results of the current page:

```csharp
var page = await client.Messages.Batches.List();
while (true)
{
    foreach (var item in page.Items)
    {
        Console.WriteLine(item);
    }
    if (!page.HasNext())
    {
        break;
    }
    page = await page.Next();
}
```